**Reading todo statuses from an agent**

A progress display built on the Claude Agent SDK needs to know what each todo status means. `pending` is a task Claude has identified but not begun, and `in_progress` is one it has started. Completed means the task finished successfully. Removal is also expressed as a status: Claude drops an unneeded item by sending `status: "deleted"` through `TaskUpdate`. These stages make up the todo lifecycle. They appear only in sessions with task-tracking tools, which Claude Opus 4.7, Claude Sonnet 4.6, Claude Haiku 4.5 and earlier models have by default and other models get after opting in.